After asking AI to summarize three months of guest feedback, a bed-and-breakfast owner named Henrik has a tidy write-up he'd like to put in his guest newsletter. It reads well, and he is tempted to send it untouched.

Claude Academy's AI Fluency for Small Businesses course would have him practice Diligence first. Diligence is the second half of the Delegation-Diligence loop: having decided what to hand to AI, you own what comes back. The question is, "Did AI get this right, and am I owning the result?"

The course names three actions. Henrik verifies the output against what he knows, comparing the summary with the comments he has read himself. He is transparent about AI's role, including with customers, so he tells readers that AI helped prepare the summary. And he stands behind the output as the person publishing it.